**Troubleshooting: The Same `ant` List Command Behaves Differently in a Terminal and in a Pipe**

**What you see.** Typing `ant models list` into `ant`, the Claude API's CLI, opens a full-screen browser. Piping that command into another program yields uncolored, indented JSON.

**Why the layout changes.** List and retrieve commands choose their default by destination. A terminal gets the interactive explorer, and a pipe gets indented JSON. Commands that create or modify resources default to `auto`. Passing `--format` replaces either default.

**Leaving or using the browser.** The explorer is a fold-and-search text interface (TUI) for large responses. Press `q` to exit, `/` to search, and the arrow keys to expand or collapse nodes. To request it by name, run `ant models list --format explore`.

**Why the color disappears.** Standard output is colored by default only when it goes to a terminal. Add `--color` or `--no-color` to decide yourself. Either flag wins over the `NO_COLOR` environment variable, but neither wins over `FORCE_COLOR`, so check that variable when a flag seems to be ignored.

**Fix.** State the format. The choices are `auto`, `json`, `jsonl`, `yaml`, `pretty`, `raw` and `explore`. Both `auto` and `json` give indented JSON. Avoid `pretty` when a program reads the result: it draws a box around the response for human readers, and that output isn't JSON.

If `head` or `grep` returns fragments of an object, switch to `jsonl`:

```bash
ant models list --format jsonl | head -n 3
```

List endpoints auto-paginate, and `jsonl` puts each item on its own line of JSON, so this pipeline returns three whole items.